# How to restrict and localize web_search for a Managed Agents agent

These steps build a `tools` entry for the Claude Managed Agents Create Agent call, `POST /v1/agents`. The endpoint is in beta and needs `anthropic-beta: managed-agents-2026-04-01`.

1. **Set the baseline.** The built-in toolset has `type: "agent_toolset_20260401"`, and its `default_config` applies to every tool in the set. Its `enabled` field defaults to true when unspecified. Its `permission_policy` is the default for whether calls are auto-approved or need confirmation.
2. **Add an override.** Put an object with `name: "web_search"` in the toolset's `configs` array.
3. **Pick one domain filter.** `allowed_domains` returns only results whose host is a listed domain or one of its subdomains. `blocked_domains` never returns results from such hosts. The two fields cannot be combined.
4. **Write plain hostnames.** An entry looks like `docs.example.com`, without a scheme or port, and may carry a path suffix. A list takes up to 64 entries. To apply no filter, omit the field, because an empty list is rejected.
5. **Localize if useful.** `user_location` gives an approximate location for search results. Its `type` must be `"approximate"`, the only supported precision. `city`, `region` and `timezone` are optional and 1 to 255 characters each, and the optional `country` is an uppercase two-letter ISO 3166-1 code. The timezone is an IANA identifier.

```json
{
  "type": "agent_toolset_20260401",
  "default_config": {
    "enabled": false,
    "permission_policy": {"type": "always_ask"}
  },
  "configs": [
    {
      "name": "web_search",
      "enabled": true,
      "allowed_domains": ["docs.example.com"],
      "user_location": {
        "type": "approximate",
        "city": "Los Angeles",
        "region": "California",
        "country": "US",
        "timezone": "America/Los_Angeles"
      }
    }
  ]
}
```

Here the baseline turns the built-in tools off, and the override turns search back on for `docs.example.com` and its subdomains.